**Q: The checklist from `/demand-draft` has a work-product header. The letter should get the same header to be safe, yes?**

No. The `/demand-draft` skill in Anthropic's litigation-legal plugin puts the work-product header on the internal checklist only. The letter is an external deliverable, so the version sent to the counterparty must not include `PRIVILEGED & CONFIDENTIAL — ATTORNEY WORK PRODUCT`.

The checklist is the post-send file written under the plugin's config directory:

```
~/.claude/plugins/config/claude-for-legal/litigation-legal/demand-letters/[slug]/checklist.md
```

Here `[slug]` identifies the demand. The file has four parts: pre-send, send mechanics, after send and the materiality call. Its header comes from the plugin config and differs by the user's role.